`Plugin directory checks for` are the opening words of a block in the output of Claude Code's `claude plugin validate` command. The block lists findings, a missing README being one example, drawn from a subset of the checks that Anthropic's directory runs on a submitted plugin. By default these findings are only reported. They alter the verdict line and the exit code solely when the command is run with `--profile directory`, a flag that requires Claude Code v2.1.305 or later.